**Briefing for estimators: when a routing cannot be priced from**

In Anthropic's Claude for Manufacturing plugin, the data-consolidate skill joins plant data, and the `quote-build` skill uses the results for quoting. A routing is the operation list for one revision of a part, and it receives stricter treatment than ordinary part records.

For ordinary records, a revision suffix mismatch (Class 4) arises because one system carries the revision on the identifier and the other does not. It is detected at rung 5 of the skill's normalization ladder, when stripping the suffix yields a match. The skill then strips and matches, saves the revision in a separate column, notes that only one side had revision data, and never throws it away.

For routings, that match is exactly the mistake. A routing written for revision 1 would match a drawing at revision 2, yet the later revision may have tightened a tolerance that adds an operation. The skill applies no automatic fix and reports a *routing revision mismatch*: the revision the routing is for, the revision being quoted or current, and what the drawing's revision history says changed, where that is available. The routing remains on the `routings` tab marked `revision_mismatch`, and `quote-build` shows it as superseded and never prices from it.

A routing that carries no revision is neither a mismatch nor a match. It is reported as revision-unknown and never assumed current, and `quote-build` may use it only with that label on every line it touches.

Finally, a routing whose part number matches nothing in the item master at any rung is reported under Class 1 as a "routing with no matching part", with its operations and no automatic fix. The part was renamed, retired or never set up. That routing is never used to quote a part it merely resembles.